ZDR, short for Zero Data Retention, covers some versions of the Claude API's web tools and not others. `web_search_20250305` and `web_fetch_20250910`, the basic versions, are eligible. Versions `_20260209` and later, which add dynamic filtering of search results, are not eligible by default, since dynamic filtering relies on code execution internally. One caution applies to web fetch even in an eligible configuration: when Claude fetches content from a website, that site's publisher might retain any parameters passed to the URL.